Kwame builds an intake app for a mobile screening van. It must create a patient and a result for that patient in one request, yet the patient has no server address for the result to point to.

Inside a FHIR transaction Bundle, an all-or-nothing group of entries, a new resource can be given a temporary `"fullUrl"` of the form `urn:uuid:...`. Another entry in the same bundle then references it by that value. The `fhir-developer` skill in Anthropic's Claude for Healthcare plugin shows this with a new Observation whose `"subject"` reference is the `fullUrl` of the Patient created in the same transaction. Kwame uses the identical string in both places:

```json
"entry": [
  {
    "fullUrl": "urn:uuid:patient-1",
    "resource": {
      "resourceType": "Patient",
      "name": [{"family": "Smith", "given": ["John"]}]
    },
    "request": {"method": "POST", "url": "Patient"}
  },
  {
    "fullUrl": "urn:uuid:observation-1",
    "resource": {
      "resourceType": "Observation",
      "status": "final",
      "code": {"coding": [{"system": "http://loinc.org", "code": "8480-6"}]},
      "subject": {"reference": "urn:uuid:patient-1"}
    },
    "request": {"method": "POST", "url": "Observation"}
  }
]
```